A stargazing planner built on Claude Fable 5.2 shortens long chats by cutting early messages, and a colleague pastes this Messages API failure into the team channel asking what it means:

```text
messages.7.content.0: Invalid `signature` in `thinking` block. The block is bound to a different conversation. Remove the block, or set `thinking.block_binding.prefix_mismatch_behavior` to "drop_block".
```

This is the 400 from preserved thinking, the check that ties each `thinking` block to the conversation that produced it. The leading path, `messages.7.content.0`, points at the failing block. "Bound to a different conversation" means that the history sent before the block no longer matches what its `signature` recorded, here because messages were cut.

The text offers two remedies: remove that block from the request, or set `thinking.block_binding.prefix_mismatch_behavior` to `"drop_block"`. The second needs the `thinking-binding-controls-2026-08-01` beta header; without it, the field is itself a 400.